**Q: Beginner here. "Access denied" seems to come in several flavors on the Claude API. How do I know whether it's my key, my permissions, or something else?**

Read the status code and error type together, because each points somewhere different.

A 401 `authentication_error` is about the key itself: it is invalid or missing. A 403 `permission_error` means the credential is not allowed to perform the operation you asked for. A 404 `not_found_error` means the endpoint is unknown, or the model was not found or is not available to your organization.

That last case surprises people, since a model your organization can't use normally shows up as 404 rather than 403. None of the three is retryable. Something has to change first: the key, the access, or the endpoint or model ID in the request.